# The life of one MCP Task, from call to result

Follow a single call through Claude Managed Agents (beta): an agent's script asks a video-rendering MCP server to render a film.

**Before the call.** Two things have to be in place. The session must have async tools, and the MCP server must support the MCP Tasks extension along with protocol version `2026-07-28`.

**At the call.** The choice belongs to the MCP server, which determines whether this call becomes an MCP Task. If it does, the call can run longer than an MCP tool's usual time limit.

**While the film renders.** The agent is free to do other work. The thread's status remains `running`, so runtime accrues the whole time. Should the rendering server report that it is 60 percent done, the agent still can't see that progress. In the background, Anthropic's server keeps checking the task's status.

**At a normal end.** The script receives the result. No special events exist for MCP Tasks: the call has the same events as any other MCP tool call, and `agent.mcp_tool_result` comes when the call ends.

**At an early end.** In some cases Anthropic's server closes the call with an error result instead. Three of them are:

- The task asks for input, such as which codec to use. A session can't supply input, so the call closes and the MCP server is sent a cancel request.
- Anthropic's server ends the script, for instance at an interrupt. A cancel request goes out here too.
- The MCP server rejects a status check, or status checks fail again and again. The call closes and no cancel request is sent.

In any of these cases the render might still complete on the MCP server.